During a late troubleshooting session, Mei has only a terminal, an Anthropic API key and the ID of an encryption key record. She wants to see that record without writing a program.

One curl command against the Claude API's Get External Key endpoint does it. This beta organization endpoint retrieves a single external key config, the CMEK record for an external key, from the caller's organization. Mei's company calls the Claude API directly, so the host is `api.anthropic.com`. She stores the ID in `EXTERNAL_KEY_ID` and her key in `ANTHROPIC_API_KEY`, then runs:

```bash
curl https://api.anthropic.com/v1/organizations/external_keys/$EXTERNAL_KEY_ID \
    -H 'anthropic-version: 2026-10-21' \
    -H "Authorization: Bearer $ANTHROPIC_API_KEY"
```

The API key travels as a Bearer token in the `Authorization` header. A 200 response holds the config as a `BetaExternalKey` object in JSON. Claude Platform on AWS and Google Cloud (Anthropic managed) use other hosts and other credentials.